The field `workflow_run_id` appears on both `workflow_run.created` and `workflow_run.status_ended` in a Claude Managed Agents (beta) session, which lets a client match each dynamic workflow run's end to its start. A set of strings is enough storage. It begins empty and contains only runs that have started and not yet ended. In TypeScript:

```typescript
const openRuns = new Set<string>();
// on "workflow_run.created":
openRuns.add(event.workflow_run_id);
// on "workflow_run.status_ended":
openRuns.delete(event.workflow_run_id);
```

Python declares the same thing as `open_runs: set[str] = set()`.